**What Claude's syllabus dependency graph reveals**

The dependency graph that Claude draws from an attached syllabus separates two kinds of ordering. Some weeks sit where they do because a prerequisite forces it. Others sit there out of habit, or because the textbook happened to place them at that point. The graph displays these two groups differently, which makes the room for rearranging visible. A plain list of weeks cannot do this, since every entry in it looks equally fixed.